Besides batch, a statistician on a cell atlas project has other per-cell variables to register: some are numbers, like the mitochondrial share and the gene count, and some are groups, like the donor and the technology used. `scvi.model.SCVI.setup_anndata` in scvi-tools accepts these extra variables, called covariates, through two arguments. Numeric ones go in `continuous_covariate_keys` and grouped ones go in `categorical_covariate_keys`, each as a list of names. The data preparation reference in the scvi-tools skill of Anthropic's Bio-Research plugin shows one example of each, alongside the raw counts layer and the batch column.

```python
scvi.model.SCVI.setup_anndata(
    adata,
    layer="counts",
    batch_key="batch",
    continuous_covariate_keys=["percent_mito", "n_genes"]
)

scvi.model.SCVI.setup_anndata(
    adata,
    layer="counts",
    batch_key="batch",
    categorical_covariate_keys=["donor", "technology"]
)
```